**Q: Why compare fingerprints at all? I assumed killing the setup token on our Claude Enterprise MCP tunnel undoes whatever was done with it.**

That assumption is wrong. Revocation stops further use of the token, but any certificate authority (CA) that the token added remains on the tunnel. While the token was valid, its holder could add or revoke a CA, so the list needs a review.

Print the CA fingerprint of each install, then ask an Owner to check them against **Certificates** on the tunnel's page and look for entries that nobody can account for. If your network uses a forward proxy, leave its CA out of your expectations, because it isn't one you should expect to find in this comparison.